**Can someone show a full manifest for a Claude Code plugin that asks for both an endpoint and a token?**

Save this as `.claude-plugin/plugin.json`:

```json
{
  "name": "my-plugin",
  "userConfig": {
    "api_url": {
      "type": "string",
      "title": "API URL",
      "required": true,
      "description": "Base URL of your team's API"
    },
    "api_token": {
      "type": "string",
      "title": "API token",
      "required": true,
      "description": "Token for your team's API",
      "sensitive": true
    }
  }
}
```

The `userConfig` key lists the values that Claude Code asks the user for. Both options here are required strings, and each gets its dialog label from `title` and its help text from `description`. The one difference is `"sensitive": true` on `api_token`, which masks the input and keeps the token in Claude Code's credential store instead of `settings.json`.